A team hoping to have conversations summarized at 30,000 input tokens cannot do so with threshold compaction, the beta automatic summarization feature of the Claude Messages API (header `compact-2026-01-12`). The floor is 50,000 tokens. Thresholds such as 50,000 or 100,000 satisfy that rule and compact earlier than the default of 150,000 input tokens, which applies whenever `trigger` is omitted. The number goes in the `value` field of the `trigger` object on the `compact_20260112` edit.